**Effort-only `system` message after an `assistant` turn**

An effort-only `system` message, the carrier of a per-message effort change (Claude API beta, select models), waits when it follows an `assistant` turn. Its level begins at the next `user` turn that brings new input. In the sequence below, that is the last entry, so Claude answers it at `low`.

```json
[
  {"role": "user", "content": "Outline a backup strategy."},
  {"role": "assistant", "content": "Nightly full backups plus hourly snapshots."},
  {"role": "system", "content": [], "output_config": {"effort": "low"}},
  {"role": "user", "content": "Restate it in five words."}
]
```